**Preparing files or a git repository before an eval run**

The workspace of a Claude Code plugin eval run (v2.1.269 or later) starts empty. A case that needs fixture files or git history can build them with a Bash script stored in its case directory, executed before Claude begins. The script has 120 seconds and a minimal environment, and if it exits with a non-zero status the run fails. It is also opt-in: without `--scaffold` on the `claude plugin eval` command, it doesn't execute. Declare it as `context.scaffold_script` in `case.yaml`, since `prompt.md` frontmatter has no such field.